**Why some requests finish after a batch is canceled**

Requests in a Claude API Message Batch can still complete after a cancel call has been sent. Cancellation isn't necessarily final at the moment it starts: the system may first finish work that is already in progress and cannot be interrupted, and only then finalize it. This applies to batches canceled with the beta Cancel a Message Batch endpoint of the Message Batches API. The batch's state during this interval, from initiation until finalization, is named `canceling`.